Viktor is moving a call center web app to a new domain. The app shows Zoom's phone interface inside its pages, and he searches the `.env` file for the line that lists the permitted domains. He can't find one.

No such line exists, because that setting is kept somewhere else. The Zoom plugin for Claude says in its Zoom Phone reference: "Smart Embed approved domains are configured in Marketplace app settings, not in `.env`." Smart Embed is the Zoom Phone feature that his app loads in an iframe. To approve the new domain, Viktor opens the app's settings in Zoom Marketplace and makes the change there.

The two Smart Embed keys that do belong in `.env` have other jobs. `ZOOM_PHONE_SMART_EMBED_URL` is an optional override for the iframe URL, and `ZOOM_PHONE_SMART_EMBED_ORIGIN` sets the allowed postMessage origin to `https://applications.zoom.us`. Neither one holds approved domains.